**No Security posture row on the Admin permissions tab**

*We're on a HIPAA-ready Enterprise plan. I opened a custom role's Admin permissions tab in claude.ai and can't find any Security posture row. Who can get to that page, then?*

The missing row is expected, because organizations on a HIPAA-ready Enterprise plan don't get the **Security posture** row. That row holds the **Can view** and **Can manage** settings, so you can't use those to grant access to the Security posture page.

Whenever custom roles lack the row, three roles remain that give access to the page: **Owner**, **Primary owner**, and a custom role with **Owner access**. **Owner access** is a separate row on the same **Admin permissions** tab.